An office manager at a design agency likes the idea of rearranging seats by chatting with an assistant, but one thing holds him back. A loosely worded request might cancel someone's reservation or overwrite the seating chart before he has looked at the result.

The Robin (Workplace) listing, for the integration that connects Claude to the Robin workplace platform, describes two checkpoints. According to the listing, within this integration Claude confirms before booking, changing or cancelling anything. It also always shows a draft's changes before publishing to the live floor plan.

A draft here is a set of seat assignments prepared in scenario planning without touching the live plan, a feature for workplace teams with Robin's planning permissions. By the listing's account, the manager would see a confirmation step before any booking is altered and would see the draft's changes before they go live.